The Summary-First Convention, as set out in the estate-and-tax-brief skill of Anthropic's Claude for Financial Advisors plugin, governs the chat reply that follows the written brief. The reply opens with the same Executive Summary that opens the file, using the same sentences instead of a second summary written for chat, and then closes. The comparison table and the flags stay in the file and are not walked through in chat.